Priya runs infrastructure for a logistics company and has been asked to host sandboxes on the team's own Kubernetes cluster. She started writing Deployment and network manifests by hand and has lost track of which pieces belong together.

The anthropics/anthropic-cli repository already packages this work. Its Kubernetes recipe comes with a Helm chart named cma-sandboxes, kept under `sandboxes/kubernetes/chart`. A Helm chart is a bundle of Kubernetes templates, and each installation of it is called a release.

The unit to plan around is small: one release of cma-sandboxes installs the sandboxes of one environment into one namespace. Priya picks the environment, prepares a namespace for it, and installs a single release there. The chart does not set up its own prerequisites, such as gVisor nodes, the namespace itself or the Secrets, so she follows the recipe's install guide for those before running Helm.